Platform coverage for keep-tail compaction, the Messages API feature that puts a summary in front of verbatim recent turns, is broad and is beta everywhere. It is offered on the Claude API, Amazon Bedrock, Amazon Bedrock (bedrock-runtime), Claude Platform on AWS, Claude Models on Google Cloud (Google managed), Microsoft Foundry (hosted on Anthropic) and Microsoft Foundry (hosted on Azure). Each platform has a model list, and the lists are not all the same, so a model supported in one place may be absent from another.